**A minimum count of broken thinking blocks from live traffic**

Before replaying test conversations with `drop_block`, a developer can collect a floor for how much reasoning that setting would remove. Sending just the preserved-thinking header, with no behavior value, makes the Claude API flag thinking blocks that mismatch edited history while the model's input stays the same. This holds only without default enforcement, which excludes Claude Fable 5.2, Claude Mythos 5.2, the 5.6 models, and Claude Mythos 5.1 on the Claude API, Vertex and Foundry, where the 400 still occurs. The flags to log are `thinking_mismatch_allowed` entries.